A file-organizer app has one tool that creates nested folders and several that fetch file details in bulk. The folder tool's schema refers to itself, other code depends on that schema, and the request fails with `Circular $ref detected`.

The developer is using programmatic tool calling on the Claude API, where Claude's code calls tools from a code execution container (version `code_execution_20260120` or later). A tool whose `input_schema` has a recursive `$ref` cannot be called that way, though direct calling accepts it.

The schema can stay as it is if the folder tool remains direct-only. Either leave `allowed_callers` out of its definition or set it like this:

```json
"allowed_callers": ["direct"]
```

This choice affects only that tool. The bulk lookup tools in the same request can keep `"allowed_callers": ["code_execution_20260120"]` and still be called from code.